**Q: What can I edit on an MCP OAuth credential in a Claude API vault? Server URL too?**

The server URL can't be edited, since `mcp_server_url` is immutable. With the beta Update a Credential endpoint (`POST /v1/vaults/{vault_id}/credentials/{credential_id}`), you send an `auth` object with `type: "mcp_oauth"` and any of three optional fields:

- `access_token` is the new OAuth access token that replaces the stored one. It must be 1 to 8192 characters long with no control characters.
- `expires_at` is the time when the access token expires, an RFC 3339 date-time that must be in the future.
- `refresh` is the updated refresh token configuration.

Pair a new `access_token` with its `expires_at`, because otherwise the new token keeps the old expiry.